**How transcript entries become Postgres rows**

Every transcript entry gets its own row when the Claude Agent SDK for Python's example Postgres adapter stores a session. Three columns identify the transcript: `project_key`, `session_id` and `subpath`, which defaults to `''` for the main transcript. Order within that trio comes from `seq`, a `bigserial`, and the four columns together form the primary key. The content is in `entry` (`jsonb`), and `mtime` (`bigint`) holds an epoch-millisecond time. This is the `claude_session_store` table of `PostgresSessionStore`, the reference `SessionStore` implementation for Postgres.